Before enabling audit recording for a Claude Desktop deployment, an administrator should review what the Compliance API captures in their other organizations. The reason is scope: recording begins across all organizations that share a parent organization, not just the deployment's own. For example, if a parent organization has two organizations and the Primary Owner enables recording from one of them, both start recording. The control with this reach is the **Compliance API** switch on the **Organization settings > API** page.